**EFS feature keys and what they open up**

`data_retention_exemption`, `cmek`, `storage`, and `human_review_exemption` are the keys under `programs.efs.features` on a Claude Platform user profile. Each names something that a customer's traffic can use under Enterprise Frontier Safeguards (EFS) approval:

- `data_retention_exemption` covers models that normally require data retention.
- `cmek` covers an encryption key that the platform or the customer holds.
- `storage` covers a bucket that the platform or the customer holds.
- `human_review_exemption` covers a workspace with Anthropic Human Review turned off.

Every key carries its own `status`, either `active` or `inactive`.